Who has approved this purchase request, and what remains pending on it? Which approvals are still waiting on me? Claude can take questions like these, along with questions about a request's overall status, when it is connected to the user's account on Zip, a procurement platform. That connection comes from the Zip plugin listed in the Claude Marketplace.